**I'm writing an exhaustive switch over permission reason codes for Managed Agents tool events, with a throw in the default branch. Good idea?**

Drop the throw. A Claude Managed Agents client should tolerate an evaluation `type` or `reason_code` that it doesn't recognize: branch on the values you know, and let unknown ones pass through. For example, `'high_risk'` and `'indeterminate'` are reason codes on calls the server denies under the `auto` policy, and anything unfamiliar should fall to a harmless default. For an audit trail, log `event.evaluation`, which gives you the `type` and `reason_code`:

```ts
if (
  event.type === 'agent.tool_use' ||
  event.type === 'agent.mcp_tool_use' ||
  event.type === 'agent.custom_tool_use'
) {
  console.log(event.id, event.evaluated_permission, event.evaluation)
}
```

This TypeScript logs the object as received, so unfamiliar values are recorded too.